A product manager trying an agent exercise sees several odd notes in her terminal and assumes she broke something.

Four such outputs in the StockPilot workshop (anthropics/cwc-workshops) do not point to a mistake in her code. A line like `infra: ... (retried N×)` in eval output means transient API overload, and she should re-run that task, for example with `uv run evals --agent starter --task F3`. A `?` in the tokens column means usage capture raced, and the result is still valid. F3 PASS-SLOW means the agent got task F3 right but went over the token budget, which is the baseline behavior. A `preview unavailable` note on deploy means a research-preview feature isn't enabled for her API key; the note is harmless and the deploy still succeeded. The fix given for the overload message is to re-run that task.